**The synthesis sections of an initiating-coverage report**

The initiating-coverage skill belongs to the equity-research vertical plugin in Anthropic's financial-services repository. Its fifth and final task, Report Assembly, turns earlier work (company research, a financial model, a valuation and charts) into one Word report. Step 4 of that task covers the synthesis sections, and it fixes both their length and the order of writing.

The Risk Assessment runs 600-900 words and is pulled from the research document produced in Task 1. It describes 8-12 risks in total, sorted into 4 categories, and gives each risk 50-100 words. In the finished report this material sits under a level 1 heading, "Investment Thesis & Risks". The Task 1 text is markdown, so marks such as `##` and `**` are removed as it becomes Word paragraphs. After it comes a level 2 heading, "Investment Thesis", with 800-1,200 words that are newly written and based on all of the analysis.

Price Target & Recommendation is the shortest of these sections, at 300-500 words. It states the final recommendation, gives the price target with its upside %, lists key catalysts with timeframes, and names the key risks to the target.

The Investment Summary appears first in the report but is written last. It is the Page 1 content, 500-700 words long, made of 3-4 detailed bullets with bold headers. The skill describes it as a complete synthesis of all findings and tells Claude to write it only after the full analysis is complete.